While a database migration runs in the background, the developer of a DevOps agent wonders how her loop will notice that Claude wants to pause, and whether the server will time that pause for her.

With async tools on the Claude API (on a model that supports them), Claude pauses by calling the wait tool, declared with type `wait_20261101`. It arrives like a call to any tool that her application runs: the response has a `stop_reason` of `tool_use` and a block like this:

```json
{ "type": "tool_use", "id": "toolu_02", "name": "wait", "input": { "timeout_seconds": 120 } }
```

Claude sets `timeout_seconds` to limit this one wait. The input is optional, so her code has to handle its absence. The API doesn't act on the value, which leaves the timing to her loop.